Zero data retention (ZDR) stops applying to a Claude Console Workspace for as long as 30-day data retention is on for that Workspace. The effect is limited to the one Workspace where the setting was changed. Other Workspaces in the same Claude API organization aren't affected by the change.